To ride out busy periods, the developer of a real-estate listing writer attaches backup settings for Claude's server-side fallback only when retrying a failed call. Ordinary calls go without them. The app is now moving to requests that carry just the newest message.

That move means message threads, the Claude API beta (header `message-threads-2026-08-12`) in which a create request starts a server-held conversation and continue requests extend it. Threads have an all-or-nothing rule for server-side fallback: the `fallbacks` field is sent on every request of a thread or on none of them.

The retry-only habit breaks that rule, because the thread would mix requests with and without the field. The developer should decide when building the create request. If fallback is wanted, `fallbacks` goes on the create request and each continue request, retries included. Otherwise, it's left off the whole thread.